**Q: How is the improved meal planning prompt in the Claude with Google Cloud's Vertex AI course laid out? I want to model my own template on it.**

It has three parts: a task statement, the inputs, and a numbered "Guidelines:" list at the end.

```text
Generate a one-day meal plan for an athlete that meets their dietary restrictions.

- Height: {prompt_inputs["height"]}
- Weight: {prompt_inputs["weight"]}
- Goal: {prompt_inputs["goal"]}
- Dietary restrictions: {prompt_inputs["restrictions"]}

Guidelines:
1. Include accurate daily calorie amount
2. Show protein, fat, and carb amounts
3. Specify when to eat each meal
4. Use only foods that fit restrictions
5. List all portion sizes in grams
6. Keep budget-friendly if mentioned
```

The first line tells Claude the task. The four placeholders interpolate the athlete's height, weight, goal and restrictions from `prompt_inputs`. The closing list states the qualities that the meal plan should have.